Before opening a research agent to his consulting team, Sam wants a rough idea of how a simple recap request compares with a question that sends the agent searching.

The Claude Cookbook notebook "Hosting your agent" (May 22, 2026) recorded both kinds, using a Claude Agent SDK agent on `claude-sonnet-4-6` hosted in Docker. After a container restart, the prompt "Summarize what we have discussed so far." called no tools. Its `ResultMessage`, the summary ending the run, reported `num_turns` of 1, 7,108 input tokens, 447 output tokens and a `total_cost_usd` of 0.028029, roughly $0.028. The two earlier requests, which ran web searches, each reported `num_turns` of 3.

Those figures come from one example conversation. Sam can gather his own by sending typical prompts and reading `num_turns`, `usage` and `total_cost_usd` from each `ResultMessage`.